Removing something from Claude Files API storage starts with finding its ID, and in Python that ID usually comes from one of two places. A script that just uploaded the file still has the upload result and can read its `id`. A maintenance job may instead hold a saved string such as `"file_011CNha8iCJcU1wXNR6q4V8w"`. The first case looks like this:

```python
from pathlib import Path

uploaded = client.files.upload(file=Path("report.pdf"))
# ... use uploaded.id in Messages API requests ...
client.files.delete(uploaded.id)
```

Either form of the ID goes to the same Anthropic SDK method, `client.files.delete`.